# Close reading: what one run record says, and what it leaves to other events

A webhook arrives from Claude Managed Agents (beta, header `managed-agents-2026-04-01`). It is a `deployment_run` event, which reports the outcome of one run of a scheduled deployment, and its `data.id` is `drun_01abc124`. That value is the run ID, so it fills the path of `GET /v1/deployment_runs/{deployment_run_id}`. The record of this failed run reads:

```json
{
  "type": "deployment_run",
  "id": "drun_01abc124",
  "deployment_id": "depl_01xyz",
  "trigger_context": { "type": "schedule", "scheduled_at": "2026-05-09T00:00:00Z" },
  "session_id": null,
  "error": {
    "type": "environment_archived_error",
    "message": "environment `env_01abc` is archived"
  },
  "agent": { "type": "agent", "id": "agent_01ghi789", "version": 3 },
  "created_at": "2026-05-09T00:00:01Z"
}
```

*Who tried to run?* Deployment `depl_01xyz`, with version 3 of agent `agent_01ghi789`.

*For which slot?* The `trigger_context` names the schedule as the trigger and gives the scheduled time. The `created_at` value is one second later.

*Did a session start?* No, because `session_id` is null and `error` is filled. The error's `type` explains why session creation was rejected. Other examples of that type are `agent_archived_error` and `session_rate_limited_error`.

*How would a success differ?* The run would contain the ID of the active session it created. Python reads it as `session_id`, Java as `sessionId`, PHP as `sessionID`, and C# and Go as `SessionID`.

*How did the agent's work go?* Runs track success and failure independently of the session lifecycle, so this question belongs to session events, which arrive on the event stream or through webhooks.

*Was the deployment paused or archived?* Lifecycle changes of the deployment are delivered as their own group of webhook events, Deployment events, alongside the Deployment run events that carry run outcomes.